If agents and session history vanish after a restart of `cma-server`, the server in self-hosted Claude Managed Agents, check whether it has a database. A server without one keeps its data only in memory, which a restart wipes. For data that must outlast a restart, give the server a database. The one that self-hosted Managed Agents uses is PostgreSQL, version 16 or newer.